**Can I download a file I uploaded to the Files API?**

*I planned to treat the Claude Files API as storage: upload my PDFs, then pull them back later. The download call fails, though.*

Uploads can't be fetched back. Any file you upload has `"downloadable": false` in its metadata, and a download attempt returns a 400 error. Only files created by skills or by the code execution tool (a sandbox where Claude runs Python and Bash code) are downloadable. Those show `"downloadable": true`.

For a generated file, take the `file_id` from the `bash_code_execution_tool_result` block of the Messages response that created it. With Anthropic's Python SDK:

```python
file_content = client.files.download(file_id)

file_content.write_to_file("downloaded_file.txt")
```

Keep your own copies of the PDFs, since the API won't return them.